Ingrid, an operations lead at a small fintech, realizes she asked the wrong person to join her company's Claude API organization: there was a typo in the email address. Nobody has accepted yet, and she wants to double-check the record and withdraw it.

Each organization invite in the Claude API has an ID, written as `{invite_id}` in paths. Get Invite retrieves an invite by that ID, so Ingrid can use it for her check:

```
GET /v1/organizations/invites/{invite_id}
```

Delete Invite then removes it, using the same path with a different method:

```
DELETE /v1/organizations/invites/{invite_id}
```

The delete endpoint is described as deleting a pending invite, and that condition fits Ingrid's case because hers is still outstanding. She can afterwards invite the right address with Create Invite, `POST /v1/organizations/invites`, which invites a user by email.